**How an MCP server identifies a client without connection state**

A server running Model Context Protocol (MCP) version 2026-07-28 does not have to depend on connection state to know which client it is serving, because each request brings that information along. The protocol version and the client's capabilities travel with every request, under the keys `io.modelcontextprotocol/protocolVersion` and `io.modelcontextprotocol/clientCapabilities`. The client's identity, such as a name and version, usually comes too, under `io.modelcontextprotocol/clientInfo`, which clients should include unless configured not to. All three keys sit in the request's `_meta` object.